A 400 error on a Claude Messages API request that marks four content blocks with `cache_control` and also sets `cache_control` at the top level comes from running out of breakpoint slots. Only 4 are available, and the top-level field, which enables automatic prompt caching, needs one for itself. The two methods are compatible as long as the explicit breakpoints leave a slot free, which means three at most.